**Q: I write mods for Claude Code and want my model calls to carry on an existing conversation. Did anything land for that? Also, my number-crunching code seems slower since 2.1.339.**

Both points trace to Claude Code 2.1.339. That version added messages, tools and a `from` option to `$.model.complete` and `$.model.stream`, which mods use to call a model. The `from` option is the one you want: it continues a conversation from its cached prefix.

The slowdown matches a separate change in the release. A mod's own code now runs without a JIT (just-in-time compiler), so heavy computation takes longer than it did before 2.1.339.